Keeping full control over a codebase while an AI agent works in it rests on one step: no file is changed until the developer has been asked and has approved. Anthropic's claude.com article on the key benefits of agentic coding states "You maintain full control" and ties that statement to this approval request. The tool it is describing is Claude Code, which operates in a developer's terminal or IDE.